**stub plugin: creation tools**

stub is an accounting plugin for Claude whose marketplace listing includes six tools that begin with `create`:

```
create_account
create_asset
create_bank_account
create_folder
create_income_expenses_bulk
create_tag
```

The names cover accounts, assets, bank accounts, folders, income and expenses, and tags. A general account and a bank account have separate tools, `create_account` and `create_bank_account`. Only one name in the group, `create_income_expenses_bulk`, ends in `bulk`.